**Reference card: which inputs Claude's `messages/count_tokens` endpoint accepts**

The token counting endpoint of the Claude API takes the same structured inputs used to create a message and answers with a total, for example `{ "input_tokens": 14 }`. A few inputs that the Messages API accepts are refused here with an `invalid_request_error`.

| Input | Result at `messages/count_tokens` |
|---|---|
| System prompt and messages | Counted |
| Client tools (definitions with `name`, `description` and `input_schema`) | Counted |
| Advisor tool | Counted, for the executor's first sampling call only |
| Image sent as base64 | Counted |
| PDF sent as base64 | Counted |
| Web search, web fetch, code execution, tool search | `invalid_request_error` |
| Any other server tool except the advisor tool | `invalid_request_error` |
| MCP connector | `invalid_request_error` |
| `image` or `document` block with a `url` source | `invalid_request_error` |
| `image` or `document` block with a `file` source | `invalid_request_error` |

The refused rows have two different remedies. An image or PDF referenced by `url` or `file` becomes countable once its bytes are sent as base64 in the counting request. Server tools and MCP servers have no such conversion. For those requests, the token figures come from the `usage` object in the Messages API response.

The advisor tool is the only server tool that the endpoint allows, and its total is partial, since it stops at the executor's first sampling call.

One kind of rejection is shared by both endpoints instead of being special to counting. When an embedded image block sets `"oversized_image": "error"`, the counting endpoint rejects it exactly as the Messages API would, so that failure appears at count time.